The lobby screens in an apartment building show a daily notice written by Claude. A friendly opening line often precedes the notice, and the developer keeps a growing list of phrases to strip before display.

On Claude models that accept it, prefilling removes the need for that list. To prefill, the developer writes the beginning of the wanted format into the `Assistant` turn, and Claude continues from there. This bypasses the friendly preamble and enforces the structure.

```text
User: Write today's building notice as <notice> with <title> and <body>.

Assistant (prefill):
<notice>
    <title>
```

The model matters here. Claude 4.6 and later models and Claude Mythos Preview do not support prefilling. With those, the developer uses system prompt instructions, or structured outputs (for JSON that follows a schema) on a model that supports it.